**The `enabled` setting before a Claude Tag channel removal**

A channel's `enabled` setting, spelled `Enabled` in the C# and Go SDKs, controls whether Claude is on in that Slack channel. Before removing a channel with the Claude Tag API (beta, Claude Enterprise organizations only), find the channel's ID, which starts with `slch_`, and set `enabled` to `false`. The order matters because the API usually refuses a removal while Claude is on, a safeguard for channels in use.